**Our MCP server shares a host and port with an admin endpoint. What becomes reachable once I route to it on a Claude Enterprise MCP tunnel?**

The admin endpoint becomes reachable along with everything else on that port. A route is one line that maps a name to a server:

```yaml
docs: http://docs-mcp.example.corp:8080
```

That line names a host and a port and carries no path. It exposes each path on `docs-mcp.example.corp:8080`, and the audience is wider than Claude alone: any process that can reach the tunnel's proxy can get to those paths too. Review what else is served on that host and port before you add the route.